**If I attach artifacts to every case, does one huge file end up bloating my eval report?**

A single large file won't, because there is a size cutoff. In the full report of the `/claude-api hillclimb` workflow for Claude apps, attachment files under about 2 MB are inlined into `report.html`. Larger files stay as download links, which keeps the report from ballooning.

For example, a 300 KB screenshot is embedded in `report.html`, while a 15 MB scanned PDF appears as a link that the reviewer downloads. The threshold is approximate, so don't count on an exact byte boundary. This applies only to the full report, since the lite report renders no artifacts.